**Briefing: Questions and Answers on Anthropic's Workspaces Launch**

*What did Anthropic announce, and when?*
On September 10, 2024, Anthropic announced Workspaces, an addition to the Anthropic API Console, in an article titled "Workspaces in the Anthropic API Console." The feature was introduced so that developers could manage multiple Claude deployments efficiently.

*What is a Workspace?*
In Anthropic's words, "Workspaces are unique environments that enable you to organize resources, streamline access controls, and set custom spend and rate limits on a more granular level." The definition covers organization of resources, control of access, and limits on both spending and rates.

*Who could use the feature at launch?*
Anthropic stated that Workspaces were available to all Anthropic API users in the Console as of the announcement.

*How does a developer begin?*
The first step is creating a Workspace with a workspace-scoped API key. For further detail, Anthropic pointed readers to the guides in its Help Center.

*What visibility do Workspaces give into usage?*
Developers can see API usage and costs broken down by workspace. According to Anthropic, this view makes it easier to track resource allocation and to optimize it. A developer who keeps each deployment in its own workspace can therefore read the usage and cost of each one separately.